The vendor-agreement-review skill in Anthropic's claude-for-legal repository tells Claude to quote a liability cap's base verbatim, the base being the fee amount that the cap is measured against. It lists five things a "12-month cap" could mean: fees paid in the 12 months preceding the claim, fees payable in the current 12-month period, fees over the last 12 months of usage, fees under the current order form, or total fees ever paid. Because these can differ by an order of magnitude, ambiguous wording is to be flagged with its possible readings and confirmed before signing.